**Stripe, Cloudflare and Google security cookies on Anthropic websites**

`__stripe_mid` is a Stripe security cookie on .anthropic.com and .claude.ai with a lifespan of 1 year. `__cf_bm` (30 minutes) and `cf_clearance` (1 year) are Cloudflare security cookies on .anthropic.com, claude.ai and .console.anthropic.com. Google sets various functionality and security cookies on .google.com, with various lifespans. Anthropic lists all of these third-party cookies as necessary, and necessary cookies cannot be refused.